# How to Hand Work to a Plugin Agent from a Slash Command

A Claude Code plugin command can delegate a complex task to an agent that belongs to the same plugin. The "Agent Integration" example, `commands/deep-review.md`, in the command-development skill of Anthropic's plugin-dev plugin (claude-plugins-official repository) shows the steps.

**1. Name the agent in the prompt.** Write the target as `@$1`, a file reference to the first argument, and say which agent does the work.

```markdown
---
description: Deep code review using plugin agent
argument-hint: [file-or-directory]
---

Initiate comprehensive code review of @$1 using the code-reviewer agent.
```

**2. Define the scope.** The example lists five things the agent will perform: static analysis for code smells and anti-patterns, a security audit for potential vulnerabilities, a performance review for optimization opportunities, a best practices check against standards, and a documentation check.

**3. Point to the plugin's resources.** List the bundled files available to the agent.

```markdown
The agent has access to:
- Plugin's linting rules: ${CLAUDE_PLUGIN_ROOT}/config/lint-rules.json
- Security checklist: ${CLAUDE_PLUGIN_ROOT}/checklists/security.md
- Performance guidelines: ${CLAUDE_PLUGIN_ROOT}/docs/performance.md
```

Every path starts with `${CLAUDE_PLUGIN_ROOT}`, the environment variable that keeps references to a plugin's own files portable. Commands in the same set of examples use it to reach the plugin's `scripts/` and `templates/` folders as well as `config/`.

**4. State how the agent starts.** The example ends with this line:

```markdown
Note: This uses the Task tool to launch the plugin's code-reviewer agent for thorough analysis.
```